# Help-Desk Reference: Admin Tickets After Claude Desktop v1.46388.1

These tickets concern third-party (3P) deployments of Claude Desktop updated to v1.46388.1, released 2026-09-04.

**Ticket: sessions will not start, and an error names a settings file or registry value.**
Cause: a breaking change made Claude Code refuse to start when its managed settings could not be parsed. It applied to `managed-settings.json`, a drop-in, the device-management plist, and the Windows policy registry value. The damage may predate the update, since sessions previously ran without the unreadable settings. Fix or remove the named item, and check that these settings parse on other managed devices before rolling out further.

**Ticket: users were asked to restart after a policy push.**
Cause: the release extended the restart prompt to device-managed configuration, meaning the managed plist, Windows policy registry, or Linux managed-settings file, when it changes while the app runs. The prompt turns into a required restart after `relaunchEnforcementHours`. Formerly only changes served from a customer bootstrap endpoint prompted one.

**Ticket: a plugin marketplace that was absent is now listed with a warning.**
Cause: its `allowedPluginMarketplaces` entry is set to `auto_install` or `required` but lacks a pinned commit SHA, or lacks `manifestSha256` if the source is a `url`. Older versions dropped such entries from the marketplace list; this release showed them as available with a configuration warning. Add the missing pin.

**Ticket: SSH sessions run the wrong OpenSSH program.**
Cause: with `sshClientPath` unset, the app uses whichever `ssh` comes first on the user's PATH. The release added that setting in beta. Give it the absolute path of the OpenSSH program that should run.